Imagine a profile whose requests were all paid for by the linked customer in the Claude Platform OAuth beta. On the User profiles page of the Claude Console, those requests raise **Requests** and **Tokens** while the cost figure gains nothing. The page reveals neither the customer's payments nor their rates. The cost figure, **Your spend**, counts only what the app owner bears for that profile, before any credits from Anthropic.